**We invite contractors into Slack as guests. What decides how Claude behaves when one of them is in the channel?**

That's the `guest_policy` setting in the Claude Tag API, which is in beta and open to Claude Enterprise organizations only. It takes a guest policy object and controls what Claude does while a Slack guest is in the channel. In claude.ai it appears as **How should Claude work in channels with guests**.

The nearest level's value applies, so a channel's policy beats its workspace's, and the workspace's beats your organization's Slack defaults. If none of those levels sets a policy, the value is:

```json
{"type": "restrict"}
```